Billing for server-side refusal fallbacks (the Claude API's beta `fallbacks` parameter) follows the model that did the work. The rescue, meaning the re-run of a declined request on the fallback model, is charged at that fallback model's own rates, and cache repricing is applied automatically. A decline that happens mid-stream is billed at normal rates. Declines that come before any output are a separate case, covered in the "How refusals are billed" guidance.